Before committing to an integration, a data journalist wants one short Python script proving that Claude can use the tools on her newsroom's archive server. The server is remote and speaks MCP, a protocol for hosting tools that a model can call.

A single request through the MCP connector (beta) of the Claude Messages API is enough, because Anthropic makes the connection server-side:

```python
client.beta.messages.create(
    model="claude-opus-5-6", max_tokens=1024,
    betas=["mcp-client-2025-11-20"],
    mcp_servers=[{"type": "url", "url": "https://example/sse", "name": "example-mcp"}],
    tools=[{"type": "mcp_toolset", "mcp_server_name": "example-mcp"}],
    messages=[{"role": "user", "content": "Find our stories on rail strikes."}],
)
```

The call goes through `client.beta.messages.create` and carries the flag in `betas`. She swaps in her server's URL. The `mcp_servers` entry describes the connection, and the `mcp_toolset` entry in `tools` refers to it by the same name, `example-mcp`. Both parameters are required together.